An `mcp_oauth` credential is what a Claude Managed Agents (beta) vault stores for an MCP (Model Context Protocol) server protected by OAuth. A vault is the credential store that a session attaches. With the PHP SDK, the type is a key in the `auth` array, at the same level as `mcp_server_url`, `access_token`, `expires_at` and the nested `refresh` array, shown here as `$refresh`.

```php
$credential = $client->beta->vaults->credentials->create(
    vaultID: $vault->id,
    displayName: "Alice's Slack",
    auth: [
        'type' => 'mcp_oauth',
        'mcp_server_url' => 'https://mcp.slack.com/mcp',
        'access_token' => 'xoxp-...',
        'expires_at' => '2026-04-15T00:00:00Z',
        'refresh' => $refresh,
    ],
);
```